"Rolled back automatically" was the planned behavior for a configuration-drift tool at a car-rental company: whenever a Claude Enterprise security control moved from passed to failed between two reads, the tool would assume an administrator had edited something and open a revert task. The first such task had nothing to revert.

The tool compares responses from the Compliance API's Security posture endpoint, `GET /v1/compliance/organizations/{organization_id}/security_posture`, which evaluates every control on each call. A result can change with no setting changed, for example when an end date comes or when Anthropic changes a recommended value. A difference between two responses therefore does not prove an edit.

Before naming a cause, the tool should match entries by `id` and compare `current_value`, `desired_state`, `status` and `attestation` in both responses. The task it opens should say that the result changed, show those fields side by side and leave the cause for a person to confirm.